**`cache_control` breakpoints: a cap of 4 and no fee**

A `cache_control` parameter defines one cache breakpoint in a Claude Messages API prompt, marking a point up to which content is cached. One prompt may contain up to 4 of them. The breakpoints are free, and using one, two or all four has no effect on pricing. Claude prompt caching bills three things on the input side: content written to the cache, content read from the cache, and regular input tokens for whatever stays uncached.